**`.addBeta()` in Java and where other SDKs take Files betas**

`.addBeta()` is how the Anthropic Java SDK takes the name of a beta when you call a Files API feature that is in beta through `client.beta().files()`. Rust uses `.add_beta()`, C# and Go use `Betas`, and Python, TypeScript, PHP and Ruby use `betas`. In each language the call goes through the beta Files namespace. One such feature is `scope_id`, which, under a Managed Agents beta header, limits a file list to the files of one session.